A logistics company keeps its shipment data behind an in-house service. Tomasz, who maintains the routing code, wants Claude Code to use that service while it helps him, but nothing among Claude's built-in capabilities covers a system his own company wrote.

The Model Context Protocol (MCP) addresses this gap. It allows Claude Code to connect to external services and tools through MCP servers, which are programs that provide specific tools, resources or integrations. A user isn't limited to what Claude can do out of the box, because connecting a server adds custom functionality. Tomasz can build a custom MCP server for the shipment service and register it from the command line:

```bash
claude mcp add [server-name] [command-to-start-server]
```

The MCP client built into Claude Code then talks to his server, and the server reaches the shipment service.